**Why a file path click may open nothing on Linux or WSL**

If holding `Ctrl` and clicking a file path in fullscreen Claude Code does nothing on Linux or WSL, check whether a file manager on the system provides the D-Bus interface `org.freedesktop.FileManager1`, since the click depends on it. Where Claude Code handles the click, the expected result for a path in tool output is the file manager showing that file selected. The gesture for links and paths in fullscreen rendering (research preview) uses `Ctrl` on Linux and Windows and `Cmd` on macOS.